Freshservice is a plugin listed in the Claude marketplace on claude.com. It lets users manage IT service requests, incidents and assets directly from Claude. The listing carries the tagline "Manage tickets, assets, changes, and IT requests." and offers an "Add to Claude" button. Its address is claude.com/marketplace/plugins/freshservice.